The finish-the-task additions are two system prompt blocks for Claude Fable 5.1, a model that can run very long tasks with little guidance on methodology, especially when the goal is clear, but sometimes ends a turn early. The first tells the model not to ask about work already requested and to carry out the next steps it has stated. The second defines the user's request as the scope of the deliverable. Claude API developers should apply both; under a prompt length limit, the first alone keeps most of the effect.